**Q: Generated test inputs are only for evals, right? I was going to throw mine away after checking my prompt.**

Keep them, because they have a second use. The Claude Cookbook recipe "Generate synthetic test data for your prompt template" (August 2024) names two things to do with the test cases Claude generates. One is evaluation: you substitute the values into your prompt template and see how Claude performs on realistic inputs. The other is prompt improvement: you pair each test case with a golden answer, meaning the ideal output for that input, and put the pairs into the prompt as multishot examples, which are several worked input/output demonstrations. The recipe calls realistic inputs half the battle in getting ideal input/output pairs.